Firmware builds at a drone maker depend on a cross-compiler and test rig installed on one lab machine. The developer wants an agent to edit and compile code there, but has no wish to write the loop that calls the model and feeds back results.

Claude Managed Agents splits the job this way when an environment is created with `config.type: "self_hosted"`. Anthropic's orchestration layer keeps running the agent loop. Bash commands, file operations and code run inside a container that the drone maker controls, so the filesystem contents and the sandbox's network egress stay in its environment.

Two limits apply. The inputs and outputs of each tool call, such as compiler output, still travel to Anthropic's control plane, because the model needs to see results. And `web_search` and `web_fetch` run on Anthropic's servers in any case.